**Tools for building and launching chaos experiments**

For drafting, creating, reading and running chaos experiments, Claude has the tools `draft_experiment`, `create_experiment`, `get_experiment` and `run_experiment`. Work with templates is covered by `list_templates`, `get_template` and `create_experiment_from_template`. All seven appear in the tool list of the Steadybit connector, the Claude marketplace integration for the Steadybit reliability and chaos engineering platform.